**Review comments on a Python pull request: a second allowlist in the request hook**

The pull request changes a Playwright driver for the browser toolset, a beta class in Anthropic's Python SDK that lets Claude operate a browser. The author added a request hook, which is the function the automation library calls before each request, and gave it its own host list.

*Comment 1: the hook is worth adding.* The URL policy, the function passed as `url_policy`, examines the URL of a `navigate` call and nothing else. A clicked link, a submitted form, a redirect, or an image or script on an allowed page can still contact a host the policy would refuse. Egress rules on the container should block those hosts, and the hook adds a check inside the driver.

*Comment 2: remove the duplicate list.* The policy already decides through `is_allowed(url)`, the project's function that returns `True` for `about:blank` and for listed hosts over `http` or `https`. Call it from the hook too, so the rules are written once:

```python
class MyBrowser(BetaAbstractBrowserToolset20260801):
    ...

    # Registered with context.route("**/*", self._guard)
    def _guard(self, route):
        if not is_allowed(route.request.url):
            return route.abort("blockedbyclient")
        route.continue_()
```

*Comment 3: the description overstates coverage.* It says that all traffic is now checked. A hook of this kind misses WebSocket handshakes, service-worker requests and redirect hops. Block service workers, and check handshakes and redirect hops with a hook that sees them.

*Comment 4: prepare WebSocket URLs.* Because `is_allowed()` accepts only `http` and `https`, it refuses `ws://` and `wss://` even for a listed host. Rewrite the scheme first:

```python
def websocket_allowed(url: str) -> bool:
    if url.startswith("ws://"):
        url = "http://" + url[len("ws://"):]
    elif url.startswith("wss://"):
        url = "https://" + url[len("wss://"):]
    return is_allowed(url)
```